**Memo to a product manager: what users will see in our Claude Opus 5.6 lesson studio**

You asked what teachers will notice when the studio generates physics lessons with Claude Opus 5.6. There are four things to plan for.

*The output can move.* Claude Opus 5.6 can write code that builds simulations, animated explainers, and 3D scenes. It can also reason about how physical parts fit and work together, which suits lessons on pulleys and levers.

*The waiting screen can say something useful.* If we set `display: "titles"`, Claude Opus 5.6 can stream short titles that describe what it's working on, and we can show them as progress. These are called thinking titles. Two cautions apply: they replace the thinking summary, and they are in beta on Claude 4 and later models.

*Time estimates describe the model.* Claude Opus 5.6 bases its rough time estimates on its approximate writing speed, which the API gives it in a short note added to the system prompt. When a teacher assigns it a task and asks how long that will take, the answer usually assumes that the model does the work. It shouldn't be read as the teacher's preparation time. Teachers might also see the model mention its speed or repeat the note.

*Plans might have no calendar.* A plan from Claude Opus 5.6 might leave out timelines and waiting periods, such as those for rolling lessons out across several schools. For the "plan my term" button, our prompt should ask for a timeline explicitly and state who will do the work, for example the teacher and one lab assistant.